"Quick Probes" is step 6 of the general skill runbook in the Zoom plugin for Claude, part of Anthropic's knowledge-work-plugins repository. It contains three checks. The first is that the routing matrix still points to existing `SKILL.md` files, which are the skill entrypoints. The second is that use-cases include at least one concrete implementation chain. The third is that the OAuth/scopes guidance matches the current Zoom Marketplace app model.